**Q: How isolated is a Claude Security scan when it runs in GitHub Actions? Could anything it reads get out?**

A scan run by the Claude Security GitHub Action executes in a sandbox with three restrictions: it has no network, it has no `sudo`, and it does not have the job's token. The model credential is handled separately. The scan can spend that credential, meaning its model requests are made on it, but the scan does not hold the credential.

Information can still get out. What the scan reads can leave by two routes: a model request, or the review on the pull request. The lack of network access therefore does not guarantee that file contents stay on the runner, and the action's rules tell you to leave no credential in the checkout.